With **Send file content** off, its default, label screening still works in Inference hooks for Claude Enterprise. In the beta file checks, each covered upload produces a file frame, the message sent to the organization's AI security server for a verdict. Anthropic reads Microsoft Purview Information Protection (MIP) sensitivity labels from the file's own bytes in either position of the switch, so the server can decide from labels while the frame holds none of the file's bytes or text. This applies to file frames only. Prompt frames, sent while **Check prompts and tool calls** is on, can hold text extracted from a file the server allowed.